**Where requests go and where conversations are kept**

Conversation history stays in local storage, while inference (running the model to generate replies) passes through whichever cloud provider the organization has configured. That is how Anthropic describes the beta of Claude Desktop for organizations on AWS, Google Cloud, and Microsoft Foundry, announced June 22, 2026. For example, an organization that configures Google Cloud has its inference go through Google Cloud, and its conversation history is stored locally.